Porting workspace-creation code between Anthropic's SDKs means watching capital letters. For a customer-linked Enterprise Frontier Safeguards workspace on Claude Platform, Java and PHP agree on the storage fields, `safeguardsStorage` and `transcriptsStorage`, but part ways on the ID suffix. Java ends in `Id` (`userProfileId`, `externalKeyId`), while PHP ends in `ID` (`userProfileID`, `externalKeyID`). C# and Go capitalize the first letter too, which gives `UserProfileID`, `SafeguardsStorage`, `TranscriptsStorage` and `ExternalKeyID`.